Tutors at a language-learning company push back whenever security flags their lesson-planning folders for Claude, so an engineer wants a one-line justification for each serious flag. The folders are Agent Skills, and the enterprise risk tier assessment rates five indicators High, each for a specific reason:

- **Code execution** (`*.py`, `*.sh`, `*.js`): scripts get full environment access when they run.
- **Instruction manipulation**, such as directives to ignore safety rules or hide actions from users: it can bypass security controls.
- **MCP server references**, written as `ServerName:tool_name`: they extend access beyond the Skill itself.
- **Network access patterns** (URLs, API endpoints, `fetch`, `curl`, `requests` calls): a potential vector for data exfiltration.
- **Hardcoded credentials** (API keys, tokens, passwords): the secrets end up exposed in Git history and the context window.

Every Skill is evaluated against these before deployment is approved.